**Q: I assumed Anthropic's Research Desk workshop was a finished app that I just run and click through. Is that right?**

No. The Research Desk workshop for Claude Managed Agents, in anthropics/cwc-workshops, is build-it-yourself. The interesting parts are left as numbered `TODO(workshop-N)` stubs, and each stub's comment spells out the exact shape to write. The workshop is divided into acts, and each act starts with filling in the stubs it needs and then running it.

Two kinds of help exist. Finished versions of the stubbed files live in `solutions/`, so if you get truly stuck you can compare your file with the matching one or copy it over. If you follow along in Claude Code, typing `/workshop` starts a bundled coach that makes or guides each change and explains it.